**Clear-cut malware seems easy enough. I'm curious how eSentire's agent does when a stolen account looks a lot like the real user going about their day.**

Anthropic's eSentire case study singles out that situation as an example of an ambiguous case: an identity compromise where the attacker's activity overlaps with a legitimate user's normal behavior. The agent has to weigh timing, geography, user agent strings, and email forwarding rules before making a judgment call. According to the case study, Claude Opus 4.6 consistently handled such cases at a level matching eSentire's best human investigators. The model also has to reason across 3,600+ distinct investigation workflows spanning every major EDR (endpoint detection and response), SIEM, and identity platform.